A Claude Code user who has configured sandbox allowRead paths or allowed domains may find that those entries are being ignored. Since release 2.1.290, both /status and doctor warn when managed settings are the reason. A second case also draws a warning from that release on: a settings file that is really a link pointing outside its folder, specifically a managed settings file linked to something outside the managed settings folder.